**Which tools in the TomTom Maps MCP Server cover routes, traffic and drawing maps?**

Six of the 15 tools on the TomTom Maps plugin's Claude marketplace listing fall under those headings. For routing and traffic, the TomTom Maps MCP Server's tools include tomtom-routing, tomtom-reachable-range, tomtom-ev-routing and tomtom-traffic. For maps and visualization, the two tools are tomtom-dynamic-map and tomtom-data-viz. These groups line up with the listing's description of the server, which names routing, traffic and dynamic map rendering among the TomTom location services that it gives access to.